**Q: How high can effort go while thinking is turned off, and on which Claude models does the cap apply?**

The top level is `high`. On Claude Opus 5, Claude Sonnet 5.5 and Claude Haiku 5.5, a request that turns thinking off can set `output_config.effort` to `high` or anything lower. The two levels above it, `xhigh` and `max`, are refused in that combination with a 400 `invalid_request_error`.

"Off" means `"disabled"` for Claude Opus 5 and Claude Haiku 5.5, and `"between_tools"` for Claude Sonnet 5.5. The `high` limit is the same on the Claude API, Amazon Bedrock, Claude Platform on AWS, Google Cloud and Microsoft Foundry. When a task calls for more than `high`, use adaptive thinking.